Visitors to a museum scan a code beside a painting and read Claude's commentary on their phones as it is written. The developer has started inventing a line-based protocol between server and web page.

The Claude TypeScript SDK can relay the stream itself, so no custom wire format is needed. The server converts the stream, and the browser rebuilds it without an API key.

```typescript
// Server
const stream = client.messages.stream({
  model: "claude-opus-5-6",
  max_tokens: 64000,
  messages: [{ role: "user", content: "Describe this painting's era" }],
});
return new Response(stream.toReadableStream());
```

```typescript
// Browser; res is the server's response
import { MessageStream } from "@anthropic-ai/sdk/lib/MessageStream";

const stream = MessageStream.fromReadableStream(res.body!);
stream.on("text", (text) => show(text)); // show is the page's own function
const message = await stream.finalMessage();
```

The relay forwards every event, thinking and tool calls included. If visitors shouldn't see those, the server should send only the text.